**Q: A colleague told me Claude can create things like measures and bookmarks in Qlik but has no tools for removing them. Is that so?**

Your colleague is mistaken. Qlik MCP, the integration on the Claude Marketplace's Qlik listing that connects Claude to a Qlik Cloud tenant, includes matching create and delete tools for five kinds of object:

- Dimensions: `qlik_create_dimension` and `qlik_delete_dimension`
- Measures: `qlik_create_measure` and `qlik_delete_measure`
- Data products: `qlik_create_data_product` and `qlik_delete_data_product`
- Automations: `qlik_create_automation` and `qlik_delete_automation`
- Bookmarks: `qlik_create_bookmark` and `qlik_delete_bookmark`

Measures and bookmarks, the two examples you were given, both have a delete tool. The listed tools also include `qlik_create_data_object`, which is separate from `qlik_create_data_product` despite the similar name.